`managedMcpServers` ("Managed MCP servers") is a managed-configuration key in Claude Desktop on 3P (third-party mode), available since version 1.2581.0. Its value is an array of objects describing MCP servers that the organization pushes to users. A server is either remote (HTTP/SSE) or local (a stdio command). An entry can carry a `toolPolicy`, an object that maps tool names to `allow`, `ask`, or `blocked`, as in this fragment:

```json
"toolPolicy": { "read_*": "allow", "delete_*": "blocked" }
```